**Retrieve local session messages**, the Claude Compliance API endpoint for one local session's transcript, returns a 400 for some pages of very large sessions because those pages are too large to read. The error is far more frequent with `order=desc`, and retrying does not help. Read the session oldest first from its first page instead: omit `order` and `page`, then follow `next_page`.

```
GET /v1/compliance/apps/sessions/local/{local_session_id}/messages
```

Rarely, an oldest-first page fails with the same 400. In that case, contact Anthropic support and quote the `request-id` response header.